The MSApps Python LSP plugin, which brings Pyright-based Python code intelligence to Claude, carries the Verified developer tier in the Claude marketplace. According to the marketplace, Verified plugins come from developers whose identity Anthropic has verified; in this case the developer is MSApps. The listing files the plugin under two categories, Engineering and Code.